**Why `setdefault` for confirmations but plain assignment for results?**

*Reviewing Anthropic's Python reference loop for custom tools on Claude Managed Agents (beta), and this looks inconsistent:*

```python
case "user.tool_confirmation":
    states.setdefault(event.tool_use_id, event.result)
case "user.custom_tool_result":
    states[event.custom_tool_use_id] = "closed"
```

The difference is deliberate. `states` maps call IDs to their state, and `setdefault` writes only when no entry exists. The first processed `user.tool_confirmation` for a call therefore decides it, whoever sent it, and later confirmations change nothing. A result event always overwrites the state with `"closed"`, for custom, built-in and MCP tools alike.

One risk follows: a script that can use an API key, a Claude API access token or a self-hosted worker's cloud credentials can approve its own call, so keep those out of its reach. The loop needs Python 3.11+ and `anthropic` 2.19.0+.